A second-hand bookseller grades copies from sellers' descriptions using the Claude API. One faster setup lands almost exactly on two lines at once: its grading score is within the noise of the quality bar, and its cost per listing is within the noise of the cost limit. The developer assumes both need the same treatment.

The decision rules of a measured latency search (many latency changes weighed on an eval) handle them differently. For quality, a point estimate within the noise of the bar is not called yet. It gets another pass over the tasks, and it is reported as undecided if it is still inside the noise afterwards. For cost, the rule is direct: a cost per task within the noise of the limit counts as within it. The setup therefore passes on cost now and waits on one more pass for quality.